Picture a Claude Platform organization with three workspaces, all under legacy zero data retention (Legacy ZDR), that wants its own key on one of them. It switches that workspace to Standard data retention, which is 30 days, and attaches the key. The other two keep Legacy ZDR. The keyed workspace can't have retention turned off afterward. This per-workspace switch is how a Legacy ZDR organization adopts customer-managed encryption keys (CMEK).